**The `--bare` flag in Claude Code**

`--bare` is a Claude Code flag for non-interactive runs such as `claude -p`. Adding it gives roughly 10× faster startup than the default, in which Claude Code searches for local `CLAUDE.md` files, settings and MCPs. For this style of use, those inputs are usually specified explicitly with flags like `--system-prompt`, `--mcp-config` and `--settings`. The flag is opt-in for now.